Growers using a greenhouse monitoring app want a side panel that shows which sensor lookups the assistant made. The Go backend lets Claude reach a remote tool server, and its developer has been guessing the activity from the wording of the reply.

The response already records it. With the Claude API's MCP connector (beta), which exposes an MCP server's tools through `client.Beta.Messages.New`, each tool call appears in `response.Content`. The Anthropic Go SDK types it as `anthropic.BetaMCPToolUseBlock`, reached with a type switch on `block.AsAny()`.

```go
for _, block := range response.Content {
    switch b := block.AsAny().(type) {
    case anthropic.BetaMCPToolUseBlock:
        fmt.Println("call:", b.ServerName, b.Name, b.Input)
    }
}
```

`ServerName` identifies the MCP server, `Name` is the tool, and `Input` holds the arguments. Those three fields fill one row of the panel. The request itself needs `anthropic.AnthropicBetaMCPClient2025_11_20` in `Betas`.